**The 15-day default expiry on Claude Tag's Snowflake credential**

Fifteen days is the default lifetime of the credential that connects Claude Tag to Snowflake, which is why admins need a plan for rotating it. The credential in question is a Snowflake programmatic access token. It is generated for the agent's dedicated Snowflake user, and the place to do that is **Governance & security**, then **Users & roles**, in Snowsight (the web interface for Snowflake).